# Code review: a `model.complete` hook that breaks caching

This review covers a JavaScript hook in a Claude Code mod. It listens to the `model.complete` event, which lets one mod inspect or change the model requests of other mods. `NOTE` is the author's own string.

```javascript
on('model.complete', async ($, e, next) => {
  return next({ ...e, prompt: NOTE + e.prompt })
})
```

**What is right.** Passing `next` a copy of the event with a new `prompt` or `system` is how the text gets changed. Treating `e.prompt` as a string is also correct for a request with a text `prompt` and no `tools` or `from` option. If the caller passed an array of blocks (Claude Code v2.1.292 or later), `e.prompt` holds their text concatenated in order, and the array itself is in `e.promptBlocks`.

**What must change.** The note is placed in front. When a mod rewrites the start of the text, Claude Code sends the request without the caller's cache breakpoints, the markers that end the cached prefix. Appending keeps them:

```javascript
on('model.complete', async ($, e, next) => {
  return next({ ...e, prompt: e.prompt + NOTE })
})
```

**If you extend this to the system prompt.** `e.system` is a string assembled the same way, but it's absent when the caller passed no `system`. `e.systemBlocks` is present when `system` was an array.

**How the bug looks from the caller's side.** The calling mod sees `usage.cache_creation_input_tokens` and `usage.cache_read_input_tokens` both at zero on answered calls, which means nothing was cached. Its author also has three other causes to rule out: a prefix shorter than the model's minimum, which the API skips without an error; an applicable `DISABLE_PROMPT_CACHING` variable, which makes Claude Code drop the breakpoints; and a gateway that removes `cache_control` while reporting success.